After a long chat with Claude about a kitchen renovation, a contractor named Dele has a plan he likes, and he wants it as a Google document for his client. Nothing exists yet to open. He has read about two ways Claude works with Google files and is unsure which one suits him.

The difference is the starting point. With the Google Docs, Sheets, and Slides connectors, the user starts in Claude, and Claude creates and edits Google files from the chat. The Claude for Google Workspace add-on runs the opposite way: it puts Claude in a sidebar beside a file that is already open. Dele is in a chat and needs a new file, so the connectors fit. Anthropic announced both in beta on October 6, 2026. On Team and Enterprise plans, an Owner has to enable the connectors first.